# How to require approval before Claude Code pushes in auto mode

In Claude Code's auto mode, a classifier reviews tool calls so that you don't answer routine permission prompts. By default, that lets Claude push to the repository you're working in with no prompt, and the default branch is included. Claude can also open a pull request there when your task calls for one. Certain cases stay blocked, for example a push that contains a secret or a pull request aimed at another repository.

To see pushes and pull requests before they happen while leaving auto mode on for all other work, follow these steps.

**1. Add ask rules to your settings.** `permissions.ask` is the most direct mechanism:

```json
{
  "permissions": {
    "ask": [
      "Bash(git push *)",
      "Bash(gh pr create *)"
    ]
  }
}
```

Claude Code evaluates these rules before the classifier. By default you get a prompt, and the classifier has no way to auto-approve a command that matches.

**2. Check what the rules miss.** They match commands that start with `git push` or `gh pr create`. If Claude writes `git -C <dir> push` or `git -c <key>=<value> push`, the rule doesn't match and no checkpoint occurs. Add a PreToolUse hook when you need a check that inspects the full command text.

**3. Don't depend on chat alone.** Telling Claude "don't push until I review" does work as a one-off boundary for the session, because the classifier blocks matching actions that it reviews. If context compaction removes that message, though, the boundary can disappear with it. An ask or deny rule keeps it from being lost.